A Claude Managed Agents session capped at $25.00 can finish slightly above that amount. A model request that starts under the cap runs to completion even when it carries the list-priced total over, and the thread is paused only at the check before its next request. The overshoot from this is limited to one model request for each running thread. This design is the pre-request gate of the session budget, which limits new work without promising an exact stop.